An "added" repository entry has a precise meaning in the Claude Tag API, a beta limited to Claude Enterprise organizations. The term covers any entry in a request that a current read doesn't show in the same list. The definition matters for troubleshooting because repository errors, all of which have status `400`, come from requests that contain such an entry. `repository_not_available` is one of those errors.